**We just installed auxi and I'd love to have Claude drop our team bios and deal tombstones into a pitch deck. Am I right that someone has to set something up first?**

Yes. Through the auxi plugin, Claude can insert team bios, deal tombstones and slides from your organization's content library into a PowerPoint deck, but all three depend on that library existing in auxi. An admin has to set up the organization's content library there before bios, tombstones or library slides can be inserted. This condition comes on top of the plugin's general requirements: an active auxi license, plus Microsoft PowerPoint with the auxi add-in installed, running and signed in, and a presentation open.